After tidying a ferry operator's timetable-change procedures into a local directory called `example_skill`, a Python developer needs the shortest way to get it onto Claude Platform and note down whatever identifiers come back.

The directory, which contains a `SKILL.md` file, can become a custom skill for Claude Managed Agents (beta): a workspace-authored package of expertise that agents can attach. The Python SDK's `files_from_dir` helper supplies the files for `client.skills.create`:

```python
import anthropic
from anthropic.lib import files_from_dir

client = anthropic.Anthropic()

skill = client.skills.create(files=files_from_dir("example_skill"))

print(skill.id)
print(skill.latest_version_id)
```

The first line printed is the `skill_*` ID, which goes in `skill_id` when the skill is attached to an agent with `type` set to `"custom"`. The second is the ID of the skill's latest version. Agents on Amazon Bedrock get skills from folders instead of the Skills API.